Hannah works in corporate development and has built a workbook showing how buying a competitor would change her company's earnings per share. Before presenting it, she wants to know which mistakes are particular to acquisition analysis.

The audit-xls skill lists five merger-model bugs. It is part of the earnings-reviewer plugin in Anthropic's GitHub repository anthropics/financial-services, and it covers these bugs only at model scope, so Hannah should ask for the whole workbook to be audited.

Accretion/dilution, the rise or fall in earnings per share from the deal, may use the wrong share count (pre- vs post-deal). Synergies may not be phased in. The purchase price allocation may not balance. Foregone interest on cash may be left out. Transaction fees may be missing from sources & uses, the table showing where deal funding comes from and where it goes.